A seller's pitch says that last year's customers now pay more in total than they did a year ago. An investment committee member wonders whether many of them quietly left while a few bought much more. The unit-economics skill in the private-equity plugin of Anthropic's anthropics/financial-services repository separates these effects with two measures based on annual recurring revenue (ARR).

Gross retention is the percentage of beginning ARR retained, excluding expansion. Net retention (NDR) is the percentage of beginning ARR retained, including expansion. The skill warns that "NDR above 100% can mask high gross churn if expansion is strong enough", and so it tells Claude to always show both. With the two numbers side by side, the committee member can see losses that the seller's net figure would otherwise cover.